A security scan of a legacy system, together with a reviewed patch that is left for the user to apply, is the output of `modernize-harden <name>` in Claude Code's Code Modernization plugin. Planning has a similar human gate: the build waits until the phased plan has been approved. That plan, written for a steering committee, comes from the plugin's `modernize-brief <name> [target-stack]` command.